**`claude attach <id>` after a Claude Code terminal host dies**

`claude attach <id>` restarts a background session that Claude Code has already marked failed because its terminal host process died. If the session isn't marked failed yet, the command prints the cause and exits:

```text
Couldn't attach to <id> — This session's terminal host process died (the conversation is saved) — run `claude attach <id>` again to restart it on a fresh host.
```

A second run prints `Session <id>'s terminal host died — restarting it on a fresh one…` and reopens the session. Shell-command rows aren't restarted this way.